Hundreds of agents can be spawned by one Claude Code feature, which makes it worth measuring usage before committing to the whole job. The suggested method is a pilot, in which a smaller slice of the work runs first so its usage can be gauged. The feature in question is dynamic workflows, and the advice comes from Delba de Oliveira and Michael Segner's article "Loop engineering: Getting started with loops," published June 30, 2026, when dynamic workflows were in research preview.